Tenants' repair requests at a property-management firm are triaged by Claude Sonnet 4.6. Because its number is lower than the other Sonnets', the developer assumed it had less room and wrote a filter that cuts each building's history to 150K tokens, to be removed after an upgrade.

The filter can go now. Claude Sonnet 4.6 (`claude-sonnet-4-6`) is the lowest-numbered current Sonnet model, yet its context window is 1M tokens and its max output is 128K. Those figures match Claude Sonnet 5 (`claude-sonnet-5`), Claude Sonnet 5.5 (`claude-sonnet-5-5`) and Claude Sonnet 5.6 (`claude-sonnet-5-6`), so moving to a higher Sonnet version adds no input or output capacity. A Python call to the Models API confirms the live values:

```python
m = client.models.retrieve("claude-sonnet-4-6")
m.max_input_tokens   # context window (int)
m.max_tokens         # max output tokens (int)
```